Aivar Innovations Private Limited is a Preferred partner in the Claude Service partners directory. It describes itself as a co-build AI studio that takes enterprises beyond pilots to production. The company says it builds governed agentic systems, enterprise AI and cloud-native platforms with built-in compliance for BFSI (banking, financial services and insurance), healthcare and other regulated industries.